Claude Opus 4.6 is the model that categorizes new brands in QuickDesign's Spy Brands competitor ad library. During `quickdesign spy add`, QuickDesign's backend (the BFF) asks it to pick the most specific category for the brand from 20 seeded labels. Someone who wants a particular category can override the model's pick by passing the `--category <slug-or-uuid>` flag, which accepts either a slug or a UUID.